Dashboards look normal after a vending-machine company restores its agent server while reversing an upgrade. Restocking agents still send requests to the inventory tool, so the team assumes that each agent's own token survived.

Continued traffic doesn't show that. The company runs self-hosted Claude Managed Agents with workload authorization grants, a beta feature in which a `wag` credential in a vault has the server get an OAuth access token for each agent. A restore during a rollback can remove a `wag` credential. Sessions then keep calling that MCP server, with another credential or with none.

Guard against this by saving the API's record of each active `wag` credential before the rollback, using a caller that can read every vault, such as an `admin`. Keep those credentials' hosts out of the old release's `mcp` lists and `CMA_MCP__ALLOWED_HOSTNAMES`. On a release with grants, replace missing credentials before the hosts go back.